# Briefing: what the Product Counsel plugin keeps and what it leaves to the environment

**Subject.** The Product Counsel plugin, named `product-legal`, is part of the `anthropics/claude-for-legal` repository. It serves product counsel, product managers, marketing teams and legal leadership, and it is built around a risk calibration learned from a company's own launch review history.

**What persists.** The plugin's configuration lives at `~/.claude/plugins/config/claude-for-legal/product-legal/CLAUDE.md`. Because it survives plugin updates, a team runs setup a single time instead of repeating it with each new version. Setup is the cold-start interview:

```
/product-legal:cold-start-interview
```

The plugin's README does advise re-running setup when the company's risk posture changes, and gives a new regulator, a new consent decree or a new general counsel as examples. Its reason is that the calibration table built during setup is read by every other skill, and a wrong table makes every review wrong.

**What is not included.** Certain features refer to external integrations that do not come bundled with the plugin. They fall into five categories:

- document management
- launch trackers
- eDiscovery
- case management
- regulatory feeds

**How to see what is available.** The setup command doubles as a check. Running `/product-legal:cold-start-interview --check-integrations` shows which of these integrations the user's environment offers.

**Standing caveat.** All output from the plugin is a draft for attorney review. A lawyer reviews, verifies and decides, and consequential actions such as filing, sending or executing require explicit confirmation.